# Dividing work among agents: peers, specialists and graders

A multi-agent system splits a job among several agents, and designs differ in who talks to whom. Three Claude Cookbook recipes cover four arrangements.

## Peers and spawned subagents

"Async multi-agent orchestration" (June 2026) strips two asynchronous patterns down to their messaging and lifecycle mechanics. The first is a team with a fixed number N of agents, whose members message one another as peers through a shared hub. In the second, async subagents are spawned dynamically.

## A coordinator with specialists

Claude Managed Agents offers a multiagent coordinator config, set through the `multiagent` field. "Multiagent: coordinate a specialist team" (May 2026) uses it for a heterogeneous team, meaning one whose members have different roles, that assembles a sales proposal.

| Specialist | How it works |
|---|---|
| Researcher | web search |
| Librarian | reading files |
| Pricer | rules-based pricing |

Each specialist has a scoped toolset, an approach called per-role tool scoping. The coordinator also consults an advisor entry before it writes. The recipe covers two event types, `thread_created` and `thread_message_received`.

## A writer and a grader

The last arrangement separates producing from checking. Outcomes, also part of Claude Managed Agents, runs a loop of grading and revision. "Outcomes: agents that verify their own work" (May 2026) has a writer produce a research brief with citations. The grader, which is stateless, fetches each URL and tests each quote against a rubric, and its feedback prompts further drafts until the brief passes. The recipe explains `user.define_outcome`, the `span.outcome_evaluation_*` events and how to write a rubric that the grader can act on.